**Create External Key and List External Keys**

Create External Key and List External Keys are beta endpoints of the Claude API that share one path. Create External Key, called with `POST`, creates an external key config owned by the caller's organization. List External Keys, called with `GET`, lists the external key configs in the caller's organization.

```
POST /v1/organizations/external_keys
GET /v1/organizations/external_keys
```

Neither request has an ID in its path.